**I heard Claude got something new in December 2026 for finding what coworkers have built. What is it?**

That is the Explore page, which Anthropic announced for the Claude apps on December 9, 2026. Explore is a place to find artifacts, the things people make by describing them to Claude, such as a dashboard or a pricing calculator. When a coworker makes something useful and shares it on Explore, you can use it as it is or make your own version of it, so you don't have to start from scratch. At launch, Explore was in beta and ran on web and desktop.